**Q: I installed Claude Code, launched `claude` once, quit, and clicked the `claude-cli://` link in our runbook. Nothing at all happened. Surely launching it was enough?**

Launching alone isn't enough. A `claude-cli://` deep link needs a handler, which is the registration that tells your operating system to pass these URLs to Claude Code, and yours most likely isn't registered yet. In an interactive session, Claude Code registers it when you send something, not when the session starts.

To fix it on that machine:

1. Start an interactive session with `claude`.
2. Send any prompt. Even `/help` counts.
3. Exit the session.
4. Click the link again.

One other cause applies to Linux machines without a desktop environment: `xdg-open` may have nothing to dispatch the link to.